# Questions from a new organization owner in Claude for Government

*Where do I see what is stopping my members from using Claude?*
In the admin view of the web portal, open **Readiness** under **Settings**. It covers required steps as well as optional items, one of which is **Assign seat tiers to members**.

*Is there one list of all my members?*
The **Users** page has it. Each member appears with a role, a seat tier, usage measured against the five-hour and seven-day limits, and a last login.

*What happens to someone marked Unassigned?*
That person has no seat tier, the setting that grants model access. Signing in works, but Claude Desktop presents no models. Select a tier in the **Seat tier** dropdown on Users. It applies right away, and the models show up when the member next starts Claude Desktop.

*Which roles can members hold?*
The **Role** dropdown on Users offers User, Owner, and Primary Owner. Have two or more Primary Owners, so that a replacement can always be promoted by one of them. Tenant administrator, the position that manages the agency's whole deployment, is separate from these roles.

*Why is web search unavailable to my members?*
It is off by default. On the **Config** page, under **Integrations**, turn **Web search** on, save, and acknowledge how search works. Members will then approve each search, because **Require approval for each search** stays on.

*Can I give my members more idle time before they are signed out?*
Not beyond what the level above has set. **Session idle timeout**, under **Sessions and access** on Config, signs out inactive members, and a lower level is limited to shortening it.